Three requests land on the desk of a developer at a publishing house. Editors want Claude to pick up the house style guide whenever they copyedit. They want a shortcut for a long prompt they retype daily. They also want Claude to pass citation checking to a separate helper that follows its own rules.

Each request matches a different component of a Claude Enterprise plugin, the package type that extends Claude for an organization's members:

- **Skill:** instructions and files that Claude loads when a task calls for it. The style guide belongs here.
- **Command:** a saved prompt that a member runs by typing `/` and then the command's name. This replaces the retyping.
- **Agent:** a helper assistant with instructions of its own, to which Claude can hand part of a task. Citation checking fits this.

A single plugin may contain any combination of components, so all three can ship together.